**The Usage and Cost API: scope and purpose**

The Usage and Cost API on Claude Platform gives an organization programmatic, granular access to its historical API usage and cost data. It consists of two endpoints: `/v1/organizations/usage_report/messages` for usage and `/v1/organizations/cost_report` for cost. The data resembles what the Claude Console displays on its Usage page (`platform.claude.com/spending/api-usage`) and its Cost page (`platform.claude.com/spending/cost`).

This is a legacy API, and it is supported for Claude Console organizations. A new integration should use the Usage and Cost Analytics API, which is in beta and reports usage and cost with more dimensions for grouping and filtering.

Organizations use the Usage and Cost API for five kinds of work. The first is accurate tracking: it supplies precise token counts and usage patterns, so a team does not have to rely solely on counting the tokens reported in responses. The second is cost reconciliation, in which finance and accounting teams match their internal records with Anthropic billing. The third concerns the product itself, since the data lets a team monitor performance, set up alerting, and measure whether a change to the system improved it. The fourth is rate limit optimization: features such as prompt caching, or specific prompts, can be tuned to use allocated capacity efficiently. The fifth is advanced analysis that goes deeper than what the Claude Console offers.